**How do I mint a Zoom Video SDK token in Python, and can I attach a session key or user identity?**

The Session Join Pattern guide in the partner-built Zoom plugin (Anthropic's knowledge-work-plugins repository) defines a function that supports both:

```python
import jwt
import time

def generate_video_sdk_jwt(sdk_key, sdk_secret, session_name, role_type=1, session_key="", user_identity=""):
    iat = int(time.time()) - 30
    exp = iat + 60 * 60 * 2  # 2 hours

    payload = {
        "app_key": sdk_key,
        "iat": iat,
        "exp": exp,
        "tpc": session_name,
        "role_type": role_type,  # 0=participant, 1=host
    }

    if session_key:
        payload["session_key"] = session_key
    if user_identity:
        payload["user_identity"] = user_identity

    token = jwt.encode(payload, sdk_secret, algorithm="HS256")
    return token
```

`session_key` and `user_identity` are optional. Both default to an empty string and are added to the JWT payload only when they are non-empty. The function signs the payload with the SDK secret using the HS256 algorithm and returns the token.